**Am I right that the PostHog plugin always records my Claude Code sessions once it's installed?**

No, session capture is optional. The PostHog plugin for Claude Code can capture Claude Code sessions to PostHog LLM Analytics, but its listing in the Claude plugin marketplace describes this as something it does optionally. The plugin's main job is a different one: it connects Claude Code to your PostHog platform so that you can work with analytics, feature flags, experiments, error tracking and insights. For AI usage tracking, the plugin also has a slash command, `/posthog:llm-analytics`.